Translation jobs keep arriving at a subtitling service while its administrator works out what went wrong with a flagged agent. She would like the agent to stop working until it is repaired, and her first idea is to ask every team to hold off on using it.

Claude Managed Agents offers a pause for an agent that risk detection flagged. She clicks **Pause agent** on the page with the agent's findings and confirms. A pause has three effects: it stops all of the agent's running sessions, blocks new sessions, and ends the sandboxes of all its sessions.

The last effect lasts beyond the pause, because resuming the agent doesn't bring the sandboxes back. She weighs that loss before she confirms.